Only one user token may go into a single `ZoomMtg.join` call in the Zoom Meeting Web SDK. The bot-authentication reference of the partner-built Zoom plugin (anthropics/knowledge-work-plugins) marks the ZAK (Zoom Access Key) field `zak` and the On-Behalf-Of field as mutually exclusive. A bot joining on behalf of an attending user still sends the always-required JWT `signature`, along with `sdkKey`, `meetingNumber`, `passWord` and `userName`, leaves out `zak`, and supplies its OBF token like this:

```javascript
obfToken: obfToken,        // OBF token (NOT zak)
```

The field name for that token is `obfToken`.